**The life of a dynamic workflow run in Claude Managed Agents**

Some jobs are too wide for one agent working step by step, such as a review of hundreds of documents or a survey that draws on many sources. Claude Managed Agents, in which Anthropic runs the agent loop and gives each session a container for its tools, handles such jobs with dynamic workflows. The agent writes a workflow, and one execution of it, called a workflow run, puts many agents to work in phases. Every team has the feature on.

A run can be followed through four stages.

*The trigger.* The agent learns when to begin a run from a line in its system prompt. The prompt is the `system` field of the agent, the stored and versioned configuration that sessions reference. The developer therefore describes the starting condition when defining the agent.

*The execution.* Once started, the run proceeds in the background, with its agents working through the phases of the workflow.

*The observation.* A session streams events back to the application, primarily through `GET /v1/sessions/{id}/events/stream`. Events about workflow runs are named on the pattern `workflow_run.*`, so an application that cares about runs looks for the `workflow_run.` prefix.

*The revision.* After a run, a developer may want the next one to cost less, finish sooner or give better results. All three goals share the same first step, which is to read the workflow that the agent wrote. Changes come only after that reading. If it points to an edit of the agent, `POST /v1/agents/{id}` creates a new version, while sessions already running keep the version that they pinned. An agent managed with the `ant apply` command is edited in its file and applied again instead.